Every word of the prompt stays frozen in a radio station's playlist-planning assistant; the developer made sure of that. Even so, some Claude API requests rewrite the cached conversation, namely those where a routing layer adjusts request options on the fly.

Prompt text is only one of the things that can break Claude's prompt cache. Changes that invalidate it include:

- `effort`
- the thinking configuration
- the `speed` setting
- the system prompt
- a tool definition

Changing the structured outputs format also invalidates the cache for that conversation, so switching the shape of the returned playlist midway has a cost too.

The routing layer should hold these settings steady within a conversation. When something must change, it should use a form that keeps the cache where the model supports one, such as per-message effort (beta) or a mid-conversation system message, and then confirm that cache reads have not dropped.